**Q: I remember the Zoom RTMS media socket tolerating a slightly longer gap in heartbeat replies than the signaling socket. Is my memory right?**

It is. The RTMS connection architecture guide in the partner-built Zoom plugin for Claude puts the timeout at about 60 seconds without a heartbeat response on the signaling connection, which handles control, and about 65 seconds on the media connection, which carries the stream data. Both figures are approximate. A heartbeat response means replying with `msg_type: 13` (Keep Alive Response) when the server sends `msg_type: 12` (Keep Alive Request). The guide says to send that reply immediately, echoing the received timestamp, and a connection that fails to respond is closed.